A vineyard owner in Latin America keeps costs in one spreadsheet, picking records in another, and wages in a notebook that only the foreman can read. At the end of the season she wants one system that holds all of it, reachable from anywhere.

AGRI is built for this kind of operation. It is a cloud farm-management platform that agricultural operations across Latin America use to centralize their records. It brings six areas into one place: costs, labor tasks (called faenas), harvest, irrigation, warehouse and payroll. For the vineyard owner, that means the cost sheet, the harvest log and the wage book would sit together on AGRI. The Claude marketplace lists a connector for the platform, agri-mcp.tcit.cl, which lets Claude work directly inside an AGRI environment and requires an AGRI account.